Forty landscaping firms were already approved and recorded by a quote-drafting app when its developer downloaded Anthropic's fresh file of qualifying companies. Six more firms were waiting. Her first instinct was to run all forty-six through the new file and rewrite every record.

Only the six need it. The file is Anthropic's eligibility list for zero data retention (ZDR), and every change to it is published as a new version with its own `elst_` ID. A platform on the Claude API uses a newly downloaded version for end customers it hasn't marked yet. The marks already stored on the forty user profiles, under `efs_edc_20261119` in `policy_attestations`, don't change when Anthropic publishes a version or retires one, so nothing has to be sent again.

She matches the six waiting firms against the new file and marks the eligible ones with its ID, using the `platform-efs-attestation-2026-11-05` beta.